An illustrator has just finished a set of character designs and worries that, if a lookalike turns up later, she will have nothing to show that hers came first. She already works with Claude and would like to handle this from the same conversation.

spArxx.io is a connector listed in the Claude marketplace at claude.com/marketplace/plugins/sparxx-io under the title "Zero-Knowledge Blockchain Timestamping". Its pitch is "Prove you made it first." It timestamps creative work on the blockchain, through Claude or any AI agent that supports MCP, the open standard Claude uses for secure, authenticated tool access. The "zero-knowledge" label describes spArxx.io's claim that only a file's cryptographic fingerprint reaches it, never the file.

She starts from the listing's "Add to Claude" button. A human still has to provision the spArxx.io account behind the connection, so that step falls to her.